Every sub-feature of Claude Managed Agents (beta) shares one "Not eligible" status with the product as a whole. Permission policies such as `auto`, `always_ask` and `always_allow` govern when tool calls run, and they fall under that status like any other sub-feature. The data handling category that carries this product-wide status is HIPAA.